**Where do I see which roles a compliance group has?**

*Hi all, I'm fairly new to this. I'm listing groups with the Claude API's `/v1/compliance/groups` endpoint and want to show each group's roles next to its name. Is that information included, and what form does it take?*

Look at the `roles` field on each group that `GET /v1/compliance/groups` returns. It is an array of strings holding the IDs of the roles assigned to that group:

```json
{
  "name": "Engineering Team",
  "roles": [
    "rbac_role_01SGBg3kEnZrdsVR2QmyJbvD",
    "rbac_role_01HtCd4mFoAseWS3RnzKcwE7"
  ]
}
```

The entries are role IDs such as `rbac_role_01SGBg3kEnZrdsVR2QmyJbvD`, not role objects. The field can also be null instead of an array, so check for null before your code loops over it.